Skill and plugin security scanning is a feature of the Claude Enterprise plan. It examines the skills and plugins that an organization adds and looks for signs of misuse, for example a skill that sends files to a service the user didn't choose. When a skill or plugin fails the scan, Claude keeps it from being used. The feature doesn't apply to organizations using customer-managed encryption keys (CMEK), zero data retention (ZDR), or HIPAA configurations.